**Q: I've written a class that handles screen share events for the Zoom Windows Meeting SDK. How do I actually hook it up?**

It takes two lines: fetch the share controller from the meeting service, then hand it your listener. The SDK architecture guide in the Zoom plugin of anthropics/knowledge-work-plugins shows it with a listener class named `ShareEventListener`, which inherits `IMeetingShareCtrlEvent`:

```cpp
IMeetingShareController* shareCtrl = meetingService->GetMeetingShareController();
shareCtrl->SetEvent(new ShareEventListener());
```

Here `meetingService` is the top-level `IMeetingService` object through which feature controllers are reached. `GetMeetingShareController()` returns the `IMeetingShareController` for screen sharing, and `SetEvent` registers the listener. After registration the SDK itself calls the listener's `onSharingStatus` method when sharing events occur.